**How an app learns whether a Claude sign-in was approved**

An app using Sign in with Claude (beta) finds out the outcome from the query string of the request that arrives at its redirect URI. A refusal looks like this:

```text
https://app.example.com/claude/callback?error=access_denied&error_description=the+user+declined+the+request&iss=https%3A%2F%2Fidentity.anthropic.com%2Fusers&state=RANDOM_STATE
```

An approval has no error fields and delivers a one-time value in `code` instead. Both outcomes carry `iss` and `state`. This request is the callback, and the browser makes it because `auth.claude.com` redirected it there.